**Briefing: fields to respect when reading the consolidated dataset**

This note is for anyone working with skills that consume the dataset produced by data-consolidate in the Claude for Manufacturing plugin.

*The schema is a contract.* Tabs, columns and required fields come from `shared/contracts/consolidated-dataset.md`. Because the plugin treats it as its stable interface, and because `custom-connector` maps new systems onto it, any change is deliberate and comes with a version bump.

*`join_status`.* A value of `proposed_normalization` means that a key fix has been suggested and the rows it would join are still unjoined. The value becomes `normalized` only once the user says yes. A skill that reads nothing but this status must never take the proposal for a join.

*`actuals_confidence`.* A value of `probable_standard` marks an actuals row (hours booked against an operation) whose hours look like the ERP posting the routing's standard. Such rows are not removed: they stay visible, the figures behind the flag are printed, and the report uses the flag's literal value so that the estimator can locate it on the tab. The `quote-build` skill will not rank these rows above a geometry-derived estimate.

*`contradicted_by`.* This field appears on some Class 6 (one-sided) records. It names another source and record showing the activity that seemed to be missing, for instance an NCR, inspection rows or a lot citing a production work order with no output. Every consumer treats such a record as an exception. Downtime or maintenance on a machine with no production does not count as a contradiction.

*`as_of`.* If no time zone source was available, the row is marked date-only and flagged, with no invented time or zone. Two checks are weaker on those rows: cross-source correlation in `root-cause-capa` and cross-midnight attribution in `daily-production-report`.